**What flips a browser turn from running to skipping?**

*Experienced with agents, new to this toolset. What signal do I watch to stop executing a turn's actions in TypeScript?*

Watch `is_error` on the block that `toolResult` returns (`tool_result` in Python). Anthropic's manual loop for the beta browser toolset awaits a turn's calls one after another and keeps a `failed` flag that starts as false on every turn:

```typescript
let failed = false;
for (const call of calls) {
  if (failed) {
    results.push({
      type: "tool_result",
      tool_use_id: call.id,
      toolset_name: call.toolset_name,
      content: "Not executed: an earlier action in this turn failed.",
      is_error: true
    });
    continue;
  }
  const result = await browser.toolResult(call);
  failed = result.is_error === true;
  results.push(result);
}
```

`browser` is your driver, and `calls` holds its `tool_use` blocks. After the first error result, every remaining call gets the "not executed" answer.